After Claude finds a bug in his mobile app, Diego copies the explanation into Linear by hand, then pastes a summary into Slack. He wants Claude to handle those steps itself.

Connectors in the Claude Desktop app's Code tab do this. They are MCP servers with a graphical setup flow, and they link Claude to external tools such as GitHub, Slack, and Linear. In a local or SSH session with a Claude account, he adds them from the **+** button next to the prompt box. Once connected, Claude can read his calendar, send messages, create issues, and interact with his tools directly. When Diego forgets what he has hooked up, he asks Claude which connectors are configured in the session.